**Packing a lab's tool process into the agent's sandbox**

To avoid running another machine, a robotics lab starts its self-hosted worker inside the `limited` cloud sandbox of its agent on Claude Managed Agents (beta, header `managed-agents-2026-04-01`). The worker runs simulation tools and reports the results back. A lab member assumes that a worker credential is exempt from the limits on API keys.

It isn't. A self-hosted worker sends its tool results as session events, and sending session events from a `limited` cloud sandbox is a restricted call. The worker's calls fail like any other session-event call from there: 400 with a credential from the session's organization, and 400 or 403 with one from another organization.

These errors reach sandboxes in stages from December 14, 2026. The lab's setup may still deliver results today, but the worker's calls should move out of the `limited` sandbox regardless.